**What exactly is an AI "benchmark"?**

*I keep seeing percentages next to model names and I don't know what they measure. New to all this.*

Claude Academy's course AI Fluency for Scientists (beta) defines a benchmark as a standard test for AI models. Because each model receives the same test, their scores can be compared. Three parts make it up:

- **Tasks:** a fixed set of questions or problems.
- **Answers:** the correct result for every task, decided in advance.
- **A score:** the percentage of tasks that the model gets right.

When the number you see is a benchmark score, it is the share of that fixed task set that the model answered correctly. It tells you only about what that benchmark tests.